Agent memories in Claude Managed Agents on Amazon Bedrock (beta) are kept in a container that has its own name, such as "User Preferences". To connect that container to a session, a developer attaches it via `resources[]` on the session. The container is called a memory store, and the API labels it with the object type `memory_store`.